**`retrieve_metadata` and `delete` in Ruby**

Two Claude Files API methods in the Anthropic Ruby SDK deal with a file after it has been stored. `client.files.retrieve_metadata` gets a file's metadata, and `client.files.delete` removes a file. They sit on the same `client.files` object as `upload`, `download` and `list`. The Files API is out of beta, so neither method takes a beta header, provided the SDK is version 1.64.0 or later.